Rather than asking a colleague to publish each new add-on by hand, Joaquín, a build engineer at a hospital supplier, wants one shell command in his release job that hands the files to claude.ai.

The Create Plugin endpoint of the Plugins API does this with a multipart upload:

```bash
curl https://api.anthropic.com/v1/organizations/plugins \
    -H 'Content-Type: multipart/form-data' \
    -H 'anthropic-version: 2026-10-21' \
    -H "Authorization: Bearer $ANTHROPIC_API_KEY" \
    -F 'files[]=@/path/to/file'
```

Each file part must be named `files[]`, because a part named plain `files` is not read. Joaquín can send one part per file or a single `.zip` or `.plugin` archive, and the files must include the manifest `.claude-plugin/plugin.json`. The key has to be an Admin API key with the `write:plugins` scope. The API is for Claude Enterprise organizations only, and is unavailable to Claude Platform (Claude Console) organizations or those with HIPAA readiness enabled.